**Kickoff memo: what to confirm before adopting Resumable Messages**

To: engineering and purchasing

We plan to use Resumable Messages so that long turns can continue across several requests. Please confirm three items.

**1. Terms (purchasing).** The feature has beta status. Anthropic provides it under our agreement with them, such as the Commercial Terms of Service, and under the Beta Services section of the Service Specific Terms. Engineering will use the beta header `resumption-2026-10-08`.

**2. Model (engineering).** Our model ID has to be one of these fourteen:

| Family | Supported IDs |
|---|---|
| Fable | `claude-fable-5-2`, `claude-fable-5-1`, `claude-fable-5` |
| Mythos | `claude-mythos-5-2`, `claude-mythos-5-1`, `claude-mythos-5` |
| Opus | `claude-opus-5-6`, `claude-opus-5-5`, `claude-opus-5`, `claude-opus-4-8` |
| Sonnet | `claude-sonnet-5-6`, `claude-sonnet-5-5`, `claude-sonnet-5` |
| Haiku | `claude-haiku-5-5` |

Note that `claude-opus-4-8` is the only supported model from before the 5 series, and `claude-haiku-5-5` is the only Haiku model.

**3. Platform (engineering).** The beta is offered on the Claude API, Microsoft Foundry, Claude Platform on AWS, both the Anthropic managed and Google managed forms of Claude Models on Google Cloud, Amazon Bedrock, and Amazon Bedrock (bedrock-runtime). Two restrictions concern Bedrock. AWS GovCloud is excluded for both Bedrock options. On bedrock-runtime, InvokeModel is the only route, so any service of ours that calls Converse there cannot use Resumable Messages as it stands.

Reply with the model ID and platform for each service that is a candidate.